An exception with no HTTP request behind it can trace back to an oversized `max_tokens`. Before it sends a non-streaming Messages request, the Anthropic TypeScript SDK works out a duration estimate from that parameter. Once `max_tokens` exceeds 21,333, the estimate is longer than 10 minutes, so the SDK refuses to send and raises `AnthropicError`. This applies only when no `timeout` is configured. The largest value that gets through the check is therefore exactly 21,333.